**Senior Digital Skills Class plugin: just phone basics, right?**

No, phone basics is only the first of eight topics. According to its listing in the Claude marketplace, the Senior Digital Skills Class plugin, by Lex from SigmaStudioz, covers phone basics, QR menus, parking and transit apps, wallet passes, store app deals, video calls, photos and scam safety. A QR menu is a menu that a diner opens by scanning a QR code with a phone. All eight are topics for a hands-on digital-skills class aimed at older adults, which the plugin helps an organizer plan, fund, run and measure.